A team lead at a travel startup manages several agents and their stored memories through the Anthropic SDK. After an agent's configuration changed unexpectedly, she wants to list every SDK call that touched that agent, and every call that touched one memory store.

OpenTelemetry spans from the Anthropic SDK support both searches. The spans for requests carry three string attributes, each on its own group of methods:

| Attribute | Value | Found on |
| --- | --- | --- |
| `gen_ai.agent.id` | The agent ID | The agent methods |
| `gen_ai.memory.store.id` | The memory store ID | The memory store methods |
| `gen_ai.memory.record.id` | The memory ID | The memory methods |

She filters on `gen_ai.agent.id` to find the agent calls and on `gen_ai.memory.store.id` for the store. To trace a single memory, the name to use is `gen_ai.memory.record.id`, which says "record" although its value is the memory ID.